**Computer use on macOS in Cowork: save restrictions (Claude Desktop v2.42304.0)**

Computer use in the Cowork part of Claude Desktop gained tighter file-saving rules on macOS in v2.42304.0, released 2026-10-15. From that version, it stopped saving files into hidden or protected folders; Homebrew's folders and shell start-up locations were named as examples. It also stopped giving a document a hidden or otherwise protected name. The change was listed for macOS specifically, under the Cowork notes for that release.